**Four exemptions from the prefix check**

The prefix check tests whether the content before a thinking block still matches what was there when Claude wrote it. It runs on the Claude API and some cloud platforms for models with preserved thinking, such as Claude Mythos 5.2. Four kinds of difference never count as a change:

1. Request parameters other than `system`, `tools`, and messages.
2. JSON formatting or key order.
3. `cache_control` markers.
4. A tool with `defer_loading: true` that nothing has referred to.

Edits to `system`, to an earlier message, or to even one word of a tool description do count.